**"According to Wolfram Alpha" in Claude's final answer**

"According to Wolfram Alpha," was the phrase Claude used to credit its tool in the population example of the Claude Cookbook's Wolfram Alpha recipe, published April 3, 2024, whose Python code names the model `claude-haiku-5-5`. The full opening read: "According to Wolfram Alpha, the 5 largest countries in the world by population are:". The numbers that followed matched what the Wolfram Alpha LLM API had returned through the `wolfram_alpha` tool, for example 340 million people for the United States and 241 million for Pakistan.